# Decision guide: session stream or thread stream for live previews

Claude Managed Agents (beta, header `managed-agents-2026-04-01`) offers two kinds of stream that can carry event deltas, the incremental previews of an agent's text. Choose by asking whose text you want to see, since a connection previews only the thread it is reading.

| | Session-level stream | Thread stream |
| --- | --- | --- |
| Previews | The primary thread | The thread you opened |
| Path ends in | `/events/stream` | `/threads/{thread_id}/stream` |
| Read loop exits on | `session.status_idle` | `session.thread_status_idle` |

**Choose the session-level stream** to show the primary thread's reply. In the Python SDK, open it first and send the `user.message` from inside the block with `client.beta.sessions.events.send`:

```python
with client.beta.sessions.events.stream(
    session.id, event_deltas=["agent.message"]
) as stream:
    client.beta.sessions.events.send(
        session.id,
        events=[
            {"type": "user.message", "content": [{"type": "text", "text": "Start."}]},
        ],
    )
```

**Choose a thread stream** to follow a subagent. Its previews never reach the session-level stream:

```python
with client.beta.sessions.threads.events.stream(
    child_thread.id,
    session_id=session.id,
    event_deltas=["agent.message"],
) as stream:
    for event in stream:
        if event.type == "event_delta":
            print(event.delta.content.text, end="")
        elif event.type == "session.thread_status_idle":
            break
```

Here `child_thread` is a thread object from the session's thread list. The idle event signals that this thread's turn has completed. A full client also renders the `text` blocks in the buffered `agent.message`'s `event.content`, because that event is authoritative.

The SDK method name contains `threads.events.stream`, but the HTTP path does not: no `/threads/{thread_id}/events/stream` endpoint exists.